**Q: I love all the ideas in Claude Academy's assignment lesson. Chat logs, journals, narrations, AI comparisons, policy statements! Can I put them all in one big project?**

The recommendation is to pick fewer. In the Teaching AI Fluency course, the "Assignment Architecture" exercise of the lesson "Designing assignments for AI Fluency" has you review the possible components with an AI and then choose 2-3 that work together coherently for your purposes. After choosing, adapt them so they feel natural within your course context. The exercise also tells you to ensure the workload stays manageable for both students and yourself, which is the check to run on any large project you are planning.